Two caching figures, 1.7 and 1.9, describe one Claude Haiku 5.5 run of Anthropic's 79 scripted agent tasks from October 2026. Both divide the cost of the run without caching by its cost with caching. The lower one assumes a session reads only what it cached itself. The higher one uses the recorded counts, in which five parallel attempts at the same task picked up each other's entries. The difference comes from cache reads across Claude Managed Agents sessions running side by side.